**I let a project thread run on my laptop, went for lunch, and now it says "Lost contact with your folder". How do I get it back?**

That message means the Claude Code session on your computer stopped responding. In Claude Code Projects (public beta), a thread on your machine connects through Remote Control, and the usual causes are the computer sleeping or the desktop app or `claude remote-control` quitting. Wake the computer first. If the app or command is no longer running, start it again:

* **Desktop app**: reopen it and confirm the Remote Control dropdown is still set to **Continue and start new sessions** or **Only start new sessions**.
* **Terminal**: run this again in the same folder.

```
claude remote-control
```